A running coach turned developer has built a marathon training-plan app on the Claude API. It has no users yet, and she wants to know whether the long coaching instructions at the top of each request are being reused at a lower price or billed in full every time. She has no past traffic to look at.

Prompt caching is judged from the usage that responses report, not from reading the code, so a project without usage history needs to produce some. The tool is a cache probe: a throwaway script that sends one representative request two times and inspects the usage on each response. If the second response shows a `cache_read_input_tokens` value above zero, part of the prompt came from the cache. Both calls spend real tokens and may execute the app's tools.